**How an Enterprise admin makes auto mode the default**

An administrator who wants Claude Code sessions on Claude Enterprise to begin in auto mode has to set that up, because Anthropic keeps the mode opt-in on that plan. The August 14 switch to auto mode as the default for new sessions reaches Pro, Max, and Team plans but not Enterprise. The mechanism that Anthropic names for Enterprise admins to make auto mode the default is managed settings.